Early in a session, a garden-railway layout advisor built on Claude gives sharp suggestions. Far into the same thread, still inside the context window, users call the advice muddled. The developer had assumed that more history could only help.

Response quality degrades as a conversation grows. Compaction counters this by replacing older content with a concise summary, which keeps the active context small. On the Messages API, the automatic version is threshold compaction (beta, header `compact-2026-01-12`), which summarizes when input tokens reach a trigger. The default is 150,000; a lower value, down to the minimum of 50,000, brings the summary sooner. As a Python SDK argument:

```python
context_management={
    "edits": [
        {
            "type": "compact_20260112",
            "trigger": {"type": "input_tokens", "value": 60000},
        }
    ]
}
```